To isolate a policy block quickly when a Zoom Meeting SDK web join times out, repeat the attempt on another network, for example a hotspot. After that, turn off ad blockers and privacy extensions for the site. These two actions are, in that order, the first and second debug steps that the partner-built Zoom plugin for Claude gives in its Meeting SDK web reference on join timeouts and browser restrictions, in Anthropic's knowledge-work-plugins repository.